**`configs/customer.json`**

`configs/customer.json` is the profile file that you add to the configuration directory of a sandbox where an agent uses a Linked billing customer's OAuth access token. It sets the authentication type to `user_oauth`:

```json
{
  "version": "1.0",
  "authentication": {
    "type": "user_oauth"
  }
}
```

Leave `client_id` out of this profile. When a `client_id` is present, the Anthropic SDK expects a refresh token in the file and refreshes the token itself, whereas a sandbox should never be given the refresh token. Linked billing runs on Claude Platform OAuth, a Beta Service.